**`amr` values and the sign-in methods behind them**

`amr` is an array with one value in the ID token from signing in with Claude, a Beta Service, and it reports how the person signed in to Claude.

| Value | Methods |
| --- | --- |
| `fed` | Google, Apple, Microsoft, or single sign-on |
| `otp` | Emailed sign-in link, sign-in code, or organization invite link |

For any other method, the token has no `amr` claim.